Dmitri writes embedded firmware and almost never needs Claude to touch a browser. He has left the browser feature alone, yet Claude Code has offered to set it up, and he wants those offers to end.

Leaving the Claude Code key `claudeInChromeDefaultEnabled` unset is not the same as setting it to `false`. Both start interactive CLI sessions with Chrome integration off, but while the key is unset Claude Code can still offer to set the integration up. An explicit `false` stops the offer. Dmitri writes this in `~/.claude.json`, the only file where Claude Code reads the key:

```json
{
  "claudeInChromeDefaultEnabled": false
}
```

On the rare day he needs the browser, he can run `claude --chrome`, which turns Chrome integration on for that one interactive session.